`/pipeline-review` belongs to the Sales plugin for Claude, found in the Claude marketplace. The command does three things: it analyzes the health of a sales pipeline, it flags risks such as stale deals, and it produces a weekly action plan. It sits alongside `/call-summary` and `/forecast` among the plugin's commands, all of which work standalone with web search and the user's input.

```
/pipeline-review
```